**Questions developers ask about `output_format` and streaming in `anthropic` Python SDK 1.x**

*My call passes a JSON schema dict as `output_format`. Does it survive the move from 0.x?*

It does not. On `client.beta.messages.create()` the parameter is gone, and the dict moves under the `format` key of `output_config`. If the call already passes `output_config`, merge into it. Here `Ticket` is a Pydantic class and `...` stands for the remaining arguments:

```python
client.beta.messages.create(
    ...,
    output_config={"format": {"type": "json_schema", "schema": Ticket.model_json_schema()}},
)
```

*Is there a shorter way?*

Usually the better choice is `client.beta.messages.parse(..., output_format=Ticket)`, which takes the class itself instead of a generated schema.

*Why does `parse()` no longer take `stream`?*

Version 1.x removed the argument from both `messages.parse()` and `beta.messages.parse()`. Setting it to `True` never streamed anything in 0.x. Where the old code says `stream=False`, delete the argument and change nothing else.

*What if I wrote `stream=True` because I wanted streaming?*

Switch to the `messages.stream()` helper, which handles the same structured-output types as `parse()`:

```python
with client.messages.stream(..., output_format=Ticket) as stream:
    message = stream.get_final_message()
if message.stop_reason != "end_turn":
    raise RuntimeError(f"No structured output: {message.stop_reason}")
ticket = message.parsed_output
```

*Can I skip the `stop_reason` check?*

Keep it. Any stop reason other than `"end_turn"` means there is no structured output to read, so the code should fail before it touches `parsed_output`.

*May I hand `messages.stream()` a dict?*

No. In 1.x the helper raises `TypeError` for a dict `output_format` and accepts only a type there.